The remote session list in the Compliance API received two narrowing options within a few days. On November 30, 2026, the `project_ids[]` filter arrived, in beta for Claude Enterprise organizations. It returns the sessions of the named projects and takes only IDs of projects in the new projects experience. On December 3, 2026, the list became able to return only sessions with activity since a given time, using either of these pairings:

```
order_by=updated_at  with  updated_at.gte
order_by=updated_at  with  updated_at.gt
```